**Worked example: summarizing 400 reports with Claude Managed Agents**

A developer has about 400 engineering reports and wants a combined summary from an agent built on Claude Managed Agents. The agent already coordinates a small roster of agents for everyday tasks.

*Choosing the feature.* Hundreds of documents is the kind of load that dynamic workflows are meant for. The agent starts a workflow run, a background job that puts many agents to work in phases. The developer wonders whether the roster has to go, and it does not: the `workflows: {type: "enabled"}` setting can be combined with a roster, so she adds it to the agent's `multiagent` configuration and leaves the roster in place.

*Following the run.* She creates a session that references the updated agent and sends the task. Her application already handles ordinary agent events, and she extends it to recognize `workflow_run.*`, the family of events that belongs to background workflow runs.

*Adding a second opinion.* For later sessions she considers an advisor, which the agent could consult mid-turn. Reading up on it, she records two facts for her design: the feature uses consultation threads, and what the advisor delivers arrives in either plaintext or redacted form.

*Improving the result.* The first run finishes, but more slowly than she would like. She did not write the workflow; the agent did. Her next move is to read that workflow before altering anything, which is the recommended starting point for making a run faster, and equally for making it cheaper or better.